# Review questions: buckets and verification under EFS

These exercises concern a platform that offers Enterprise Frontier Safeguards (EFS) and needs to confirm that its setup works.

**1. Customer A's bucket is held by the platform. Customer B holds its own. Where do their requests go?**
A's requests use the workspace with EFS on. B's requests use B's linked workspace.

**2. After test requests for Customer A, new objects appear under `safeguards-data/slab/` but not under `slab/`. Did verification pass?**
Yes. For a platform that holds the bucket, new objects under either `slab/` or `safeguards-data/slab/` show that the setup works.

**3. The first new object arrived three minutes ago. May real traffic begin?**
Not yet. Real traffic waits until 10 minutes have passed since the first new object, so seven minutes remain.

**4. No objects appear, and the bucket is in Cloud Storage. What comes next?**
The platform follows the checks for a Cloud Storage bucket. A separate set of checks exists for an Amazon S3 bucket.

**5. A second workspace is already sending data to the platform's bucket. Does the platform still watch for new `slab/` objects?**
No. That case uses "Check your setup" in the EFS setup guide.

**6. How is Customer B's setup verified?**
A customer who holds their own bucket is verified with the check for a linked workspace, which takes the place of watching the platform's bucket.